**Controlling every edge case of a Claude tool loop**

A developer may want to decide personally what happens when a Claude turn hits the token cap, when the server pauses a long turn, when a capped turn yields no answer, or when a tool name is unrecognized. Plain `client.messages.create` calls in a hand-written Python loop give that control. The Claude Cookbook's zoom tool notebook (November 22, 2025), whose tool crops and magnifies image regions, builds such a loop in an appendix. It also has a version built on the SDK's `tool_runner`, a convenience helper whose whole job can be reproduced with those plain calls.